# Changing a Claude Code preference in one line

Working late, Benedict finds Claude Code's theme too bright and wants a dark one. He'd rather not search through menus for a single change.

The `/config` command covers both browsing and direct edits. Run alone, it opens the Settings interface for adjusting preferences, and its alias `/settings` does the same. Given `key=value` pairs, it sets a setting directly:

```
/config theme=dark
```

Other settings follow the same pattern:

```
/config verbose=true
/config model=sonnet
```

When he isn't sure what a key is called, this lists the keys the command accepts:

```
/config --help
```

The direct form has one limit. It can't turn on a setting that needs his confirmation in the panel, such as `autoContinueAtUsageLimit`. For a setting like that, Benedict opens the Settings interface and confirms there.